An assumed leading zero or a removed revision can be a mistake, since both alter what an identifier means. Each of those changes therefore gets a separate proposal, and `451` is paired with `00451` only after a test confirms that the other side of the join holds a zero-padded variant. Trimming whitespace, folding case and normalizing punctuation can be proposed as automatic. This is how the `data-consolidate` skill in Claude for Manufacturing separates rungs 4 and 5 from rungs 1 to 3 of its normalization ladder.